When a session in the Claude Managed Agents beta makes an inference call to the model, one marker event records the beginning and a second records the completion. A developer interested in tokens should read the second, since that is where the counts are reported. The opening marker is `span.model_request_start` and the closing one is `span.model_request_end`. A Go or C# program finds the counts under `ModelUsage`, a Java or PHP program under `modelUsage`, and the default field name is `model_usage`.